# Architecture of the Chat SDK × Claude Managed Agents quickstart

The `managed-agents/chat-sdk` project in the anthropics/claude-quickstarts GitHub repository puts a research analyst in a browser chat window. It divides the work between two systems. Vercel's Chat SDK owns the chat surface, and Claude Managed Agents, agents that Anthropic runs for the developer, owns the research. Each conversation is backed by one persistent Managed Agents session.

**The chat surface.** The quickstart's README describes the Chat SDK as a universal chat layer: one type-safe handler and 15+ adapters, from Slack and Teams to Discord and WhatsApp. The demo picks the web adapter, so there is no chat platform to register with. No Slack or WhatsApp app is created, no webhook is verified, no tunnel is opened, and Anthropic auth is the only credential.

**The agent.** Managed Agents does its part entirely server-side. That covers the tool loop, the sandboxed web research, session state, and optional memory stores. The user sees the reply stream token by token while a live feed shows the tool calls being made. Afterwards, each turn's tool calls remain in the transcript as a collapsible trace.

**State.** The quickstart's own server stores nothing, because each piece of chat state maps onto the session:

| In the chat app | Where it comes from |
|---|---|
| `useChat` conversation ID | A Managed Agents session ID |
| Sidebar | The sessions API |
| Transcript | Replayed from the session's event log |
| Compaction and prompt caching | Happen inside the session |